A remote MCP server widens the set of capabilities available to two groups: the developers who build on the Claude API and the end users of what they build. It does this by providing remote access to various services and tools through the MCP protocol. Developers connect Claude to one with the Anthropic MCP connector API, and they should do so only for servers they trust.